**Is context editing on the Claude API compatible with zero data retention?**

Context editing is eligible for zero data retention (ZDR), with one qualification: restrictions apply to Covered Models. The eligibility is therefore not unconditional across every model you might call.

The feature, which is in beta and enabled with the header `context-management-2025-06-27`, selectively clears specific content from conversation history as the history grows. Its context edits are applied in real time. That holds for both kinds of edit: tool use clearing, done by the `clear_tool_uses_20250919` strategy, and thinking clearing, done by the `clear_thinking_20251015` strategy. Both strategies run in the API and take effect before the prompt reaches Claude.